Keys from an encryption key rotation have to follow self-hosted Claude Managed Agents back when you redeploy an older release or restore a backup. Edit the old `.env` under Docker Compose or the `cma-server-keys` Secret under Kubernetes. Put the most recent key in `CMA_STORE__CREDENTIALS_ENCRYPTION_KEY`. For `CMA_STORE__CREDENTIALS_ENCRYPTION_KEYS_RETIRING`, a restore uses the key that was in place at backup time, while a redeploy copies whatever value the new release has, if any. Start the old server again afterward. These steps answer the log message `sealed under a different encryption key`.